`deletion_protection` is an optional Boolean on the `anthropic_beta_vault` resource of the Anthropic Terraform provider (public beta). It decides whether Terraform refuses to destroy or replace the vault, an action that deletes it. The default is `true`. Destroying or replacing the vault takes two steps: set the argument to `false` and apply that change first, then carry out the destroy or replacement.

```terraform
resource "anthropic_beta_vault" "example_beta_vault" {
  display_name        = "Example vault"
  deletion_protection = false
}
```